A page size of 20 applies when a skill's versions are listed on the Claude API and the request does not choose one. Callers who want smaller or larger pages can pick any size from 1 up to 1000 results. The control for this on List Skill Versions (`GET /v1/skills/{skill_id}/versions`) is the optional query parameter named `limit`, which takes a number.